Which parts of her team's TikTok ad work could an AI agent take on? Priya, a paid social manager, is drawing up that list, and she needs to know what kinds of tasks are in scope before she proposes anything to her director.

The TikTok for Business MCP Server, listed as a plugin in the Claude marketplace, exposes four core advertising functions as tools: campaign management, performance reporting, audience configuration and creative operations. MCP stands for Model Context Protocol, on which the server is built.

The listing describes these tools as "reliable, production-ready." It also says they allow AI agents to manage, optimize and report on TikTok advertising "through simple, structured instructions." Priya can sort her team's tasks against the four functions and cite those descriptions as the listing's own claims.